`agent.custom_tool_use` is the event that Claude Managed Agents emits when the agent calls a custom tool, one that your application handles. On this event, `evaluated_permission: "allow"` does not report a finished call. It says that the call is yours to run. Your application then runs the tool and sends the output back in a `user.custom_tool_result` event.